Which usage-field names report caching, how failures behave and what minimum each model enforces are questions that a Claude developer on Amazon Bedrock should take to AWS's prompt caching documentation, as Anthropic's docs direct. The per-model minimum prefix sizes, such as 1024 tokens for Claude Opus 4.8, hold on every platform that offers the model. Bedrock users are still sent to the AWS pages for those three details.